# Oversized and misshapen results: four rules for tool authors

Agents on a self-hosted Claude Managed Agents server read results from several kinds of tools, and the server treats an unsuitable result differently depending on where it came from.

A *custom tool* is one that you define for the agent. Long text in its result is cut, and no warning is given. A tool that dumps an entire log may therefore deliver only part of it. The remedy is to return only what the agent needs, such as the lines that match the agent's query.

An *MCP tool* comes from an MCP server that the agent names. Here the limit is 8 MiB, and a result above it is refused rather than shortened: the model reads an error in place of the result. MCP tools can also be absent altogether, because some failed MCP connections aren't retried. Getting the missing tools back might take a new session.

*Documents and search results* carry the heaviest consequence. A large one can end the session. Keep each small enough to fit the model's context window.

The last rule concerns form instead of size. A *worker* is a process that you deploy to poll a `self_hosted` environment for work. It can't hand back an image or document by URL, and a tool result with a `url` source gets a `400` error from the server.

| Result | Outcome |
| --- | --- |
| Long custom tool text | Cut silently |
| MCP result over 8 MiB | Model reads an error |
| Large document or search result | Session can end |
| Worker result with `url` source | `400` error |